**My counterpart at another company checks a bell icon for requests in Claude Organization settings. In ours I find them somewhere else. Which is right?**

Both can be right, because it depends on whether the organization has Home. In the new Organization settings layout on Team and Enterprise plans, notifications and requests are normally reached by selecting the bell at the top of the page. Organizations that have Home work differently: their notifications and requests are on Home instead of behind the bell. To work out which case is yours, check the menu, where Home appears above the sections if your organization has it.